A property-management firm runs its maintenance-scheduling agent on its own servers and sends the model calls to Microsoft Foundry. Seeing no direct connection to Anthropic in the firewall log, a developer drafts an architecture note that says Anthropic plays no part in handling the agent's requests.

That note would be wrong for self-hosted Claude Managed Agents. The server's inference provider is the service that answers its model calls. When Microsoft Foundry is that provider, the server connects to Microsoft Foundry and not directly to Anthropic, which explains the firewall log. Anthropic still operates the model and processes the calls.

An accurate note keeps the two points apart. The network destination for model calls is Microsoft Foundry, and the party that operates the model and processes those calls is Anthropic. A direct connection from the server to Anthropic exists only when the provider is the Claude API.